Budgeting alone does not unlock some models in the price list of Claude's Message Batches API. An organization first has to be verified by Anthropic, which it seeks by applying to the verification program that covers its use case, the Cyber Verification Program being one example. The models under this limited availability are Claude Mythos 5 and Claude Mythos 5.1, each $5 per million input tokens and $25 per million output tokens in batches, and Claude Mythos 5.2, at $4 and $20.